**Locating the schema file for a given lab technique**

To reach the schema for a particular measurement technique, start with the technique's name, descend through `REC` and a year and month, and open the file named after the technique. Cell counting resolves to `cell-counting/REC/2024/09/cell-counting.schema.json`, spectrophotometry to `spectrophotometry/REC/2024/06/spectrophotometry.schema.json`, and plate readers to `plate-reader/REC/2024/06/plate-reader.schema.json`. The year and month differ by technique, as these examples show. All such paths are relative to `json-schemas/adm/` in the official repository of the Allotrope Simple Model (ASM), a layout described in the instrument-data-to-allotrope skill of Anthropic's bio-research plugin.